**The tier spend-cap 429 in the Claude API**

A tier spend-cap 429 is what the Claude API returns once an organization reaches its usage tier's monthly spend cap. This response has no `retry-after` header, the header that otherwise tells a client how long to wait. Requests keep failing until access resumes. To separate the spend cap from a rate limit programmatically, check the error code.